Decisions, patterns, gotchas and conventions extracted from past analysis runs make up the durable project knowledge that Verity accumulates. A user who wants to view or manage that knowledge has a dedicated component for it in Verity by Codacy, the Claude marketplace plugin described as a pair programmer for coding agents. The component is called `learn`.